Suppose an app should alert a user whenever their Claude Managed Agents session is waiting for input. The webhook arrives, and the app checks `data.type` for `session.status_idled`. The payload holds no session details beyond IDs, so the app retrieves the session with `data.session_id`, which in the Python SDK is `client.beta.sessions.retrieve(data.session_id)`. It then responds with a 2xx status such as 204, acknowledging the delivery. That sequence of switch, fetch and acknowledge is the standard pattern for handling Managed Agents webhooks, with the ID always taken from the field named for the resource.